**`predefined_agents` and the domain lists that bind a listed agent**

`predefined_agents` is a list inside `subagents` that names agents for a Claude Managed Agents multiagent session, where several agents are coordinated within one session. An agent on that list is subject to three sets of per-tool domain lists for `web_search` and `web_fetch`:

- the `allowed_domains` and `blocked_domains` that it sets itself
- the lists of any agent that called it
- the current lists of the agent that the session runs

All lists that apply to a thread are enforced simultaneously. Managed Agents is a beta feature.